**Porting a Claude Tag audit from Python to Go, Java, C# or PHP**

An audit script should request inherited values on all three kinds of Slack read: a single channel, List Slack Workspaces and List Slack Channels. When such a script moves between SDKs, the flag that does this changes case. Go and C# write `IncludeInherited`, while Java and PHP write `includeInherited`. The Python SDK uses the parameter's plain name, `include_inherited`. In each language the value is true. These calls belong to the Claude Tag API, a beta that only Claude Enterprise organizations can use.